**Claude Tag channel removal, step by step**

Removing a Slack channel with the beta Claude Tag API (Claude Enterprise organizations only) follows this basic order:

1. Find the channel's `slch_` ID and set `enabled` (`Enabled` in C# and Go) to `false`. Under a restricted compliance configuration, such as zero data retention, only find the ID.
2. If Claude must stay off, check what the channel inherits from its Slack workspace.
3. Review the channel in claude.ai and export any transcripts to keep.
4. Send the delete request with the `slch_` ID. It can't be undone.